`extraKnownMarketplaces` is a Claude Code managed setting that registers a plugin marketplace entry. For a marketplace hosted on GitHub Enterprise Server (GHES), Claude Code registers the entry and clones the repository using the machine's existing git credentials. The Claude Code CLI and desktop clone a GHES marketplace with those same local credentials. On all of these surfaces, each user needs git access to the GHES host from their own machine. GHES support covers Team and Enterprise plans.